A Console Admin API key gets its Compliance API scope at creation time. The scope is `read:compliance_activities`, which provides access to the Activity Feed, the log of who did what and when in the organization. The key carries it only if the organization admin creates the key in Claude Console while the Compliance API is enabled for that organization. Any key made while the Compliance API is off comes without the scope.